**How to plan Claude tool use in Rust, where the SDK has no tool runner**

The tool runner is the beta SDK helper that automates tool calls, tool results and conversation management for Claude. The Rust SDK doesn't have one, so a Rust service uses the manual loop, in which the application handles each request and response itself. Suppose the service gives Claude one tool that looks up stock levels and another that looks up shipping times. Plan the work in four steps.

1. **Define the tools.** Specify a schema for each tool, write an effective description of each, and decide how to control when Claude calls them. These three tasks make up tool definition on Claude Platform.

2. **Decide whether inputs must match the schema.** If the stock lookup depends on inputs that comply with its JSON Schema, use strict tool use, the feature that enforces that compliance on Claude's tool inputs.

3. **Choose a setting for parallel calls.** Parallel tool use covers parallel tool calls by Claude, and it can be enabled or disabled. Settle which behavior the service wants before writing the loop.

4. **Handle the calls.** Parse the `tool_use` blocks that Claude returns, run the matching Rust function, and format the output as a `tool_result` response. Handle errors, such as a failed shipping lookup, with `is_error`.

Step 4 is the part that the tool runner automates in the Python, TypeScript, C#, Go, Java, PHP and Ruby SDKs. Teams in those languages still choose the manual loop when they need human-in-the-loop approval, custom logging or conditional execution.